To tell a caller whether further results remain and where to continue, a listing tool on a Python MCP server can compare the total number of results with the current offset plus the items just returned. The mcp-builder skill in anthropics/skills does this in its Python MCP server guide with two response keys, where `params` is the tool's input and `data` is the API result:

```python
"has_more": data["total"] > params.offset + len(data["items"]),
"next_offset": params.offset + len(data["items"]) if data["total"] > params.offset + len(data["items"]) else None
```

Alongside them sit `total`, `count`, `offset` and `items`. The guide's `list_items` function serializes the dictionary with `json.dumps(response, indent=2)`.